**Q: There's a `signature_delta` showing up in my Claude Messages API stream. What is it, and when does it come?**

It delivers the `signature` for a thinking block. The signature is an opaque value, so there's nothing in it for you to parse or display. Its purpose is verification: when the thinking block is passed back to the API, the signature is used to confirm that Claude generated that block.

As for timing, the `signature_delta` arrives just before the block's `content_block_stop` event, as the `delta` of a `content_block_delta` event. With a placeholder value, it looks like this:

```json
{"type": "content_block_delta", "index": 0, "delta": {"type": "signature_delta", "signature": "..."}}
```

If you plan to send the thinking block back, store the `signature` string with it.